**`lapsed` and `cleared` activities: what they match**

`lapsed` and `cleared` are Activity Feed `action` values that usually agree with a `null` `attestation` from the Compliance API's Security posture endpoint. As the newest stored activity for a control, `lapsed` with `completed` or `control_failed` is a Match only against `null`. `lapsed` with `accepted_risk` matches `null` as well as an attestation bearing the earlier activity's time with `state` `check_passing` or `setting_changed`. `cleared`, like having no stored activity, matches `null` except when `status` is `failed` and `current_value` is `null`.